`limit` and `page` control pagination on Get Chat Project Usage, the Claude API endpoint for chat project analytics on Claude Enterprise plans (scope `read:analytics`). `limit` sets the number of results per page, from 1 to 1000, with a default of 100. `page` takes the opaque cursor from a previous response's `next_page` field. When there are no more results, `next_page` is null.

```
GET /v1/organizations/analytics/apps/chat/projects?date=2026-03-02&limit=500
```